When two installs of a Claude Enterprise MCP tunnel use one connect token and you remove one of them, leave that token alone for now. Once the final removal step is done, finish by replacing it on the install that stays. For tokens belonging to the departing install only, ask an Owner to look them up by name on the tunnel's page and revoke them, namely its own connect token and any setup token it received.